**claude.ai entries in `claude plugin marketplace list --json`**

In the output of Claude Code's `claude plugin marketplace list --json`, an added claude.ai marketplace looks different from other entries. It has no local clone, so `installLocation`, the field that normally gives the cache location, is replaced by two claude.ai identifiers: `marketplaceId` and `organizationUuid`. The entry also carries `status`, and it includes `scope` when one is recorded.

```bash
claude plugin marketplace list --json
```